Claude handles both quick questions and long, complex tasks, according to Anthropic's product overview page. A long task keeps working after the user closes their laptop. Claude can run several tasks at the same time, which Anthropic calls parallel tasks, and its scheduled tasks run again on a schedule the user chooses. With the voice feature, people can talk to Claude instead of typing.